Spotify's plans for its Claude-based background coding agent, as stated in Anthropic's case study, had two technical parts. Deeper integration of Claude Code into Spotify's Continuous Integration infrastructure was expected to improve both success rates and code quality. Spotify also planned to extend the agent to macOS and iOS codebases, aiming to accelerate client engineering velocity. The team said the opportunity ahead was less about raw tooling and more about capability building, meaning helping engineers learn to craft effective prompts.